`client.files.upload` sends a file to the Claude Files API from the TypeScript SDK. Its `file` parameter takes the result of `toFile`, a helper imported from `@anthropic-ai/sdk` that here wraps a read stream and a `type` of `application/pdf`. The returned object carries `id`, the file ID, and `size_bytes`, the size in bytes.

```typescript
import Anthropic, { toFile } from "@anthropic-ai/sdk";
import fs from "fs";

const client = new Anthropic();

const uploaded = await client.files.upload({
  file: await toFile(fs.createReadStream("report.pdf"), undefined, {
    type: "application/pdf",
  }),
});

console.log(`File ID: ${uploaded.id}`);
console.log(`Size: ${uploaded.size_bytes} bytes`);
```